**Design note: a weekly executive report on Claude Code adoption**

**Goal.** Management wants a weekly report to help decide whether to expand Claude Code to more teams.

**Data feed.** We will use the Claude Code Analytics API, the Admin API endpoint `/v1/organizations/usage_report/claude_code` on `https://api.anthropic.com`. It gives programmatic access to daily aggregated usage and productivity metrics, and its data can be exported for executive dashboards and management reports. The cost panel will show token usage and estimated costs per Claude model, which is how the API breaks them down. The panel will label the cost figures as estimates.

**Fetch schedule.** Each request covers only the day named in `starting_at`, a required UTC date in YYYY-MM-DD format. A seven-day report therefore needs requests for seven separate dates. Because metrics can lag by up to 1 hour for consistency, the job will fetch a day once more than an hour has passed since that UTC day ended.

**Aggregation.** An actor is a user or an API key. One actor can produce multiple records on the same date, because each combination of `terminal_type`, `customer_type`, `subscription_type` and `is_remote` gets its own record. The job will sum an actor's records to get daily totals before building weekly figures.

**Client identification.** Integrations should set a User-Agent header to help Anthropic understand usage patterns. Ours will follow this form, with our own application name, version and URL:

```text
User-Agent: YourApp/1.0.0 (https://example.com)
```